On the Claude API, `claude-opus-5-6` charges $4 for each 1M input tokens, which is $0.000004 per token. Multiplying a token count from the TypeScript SDK's `client.messages.countTokens` by that number gives an estimated input cost in dollars. The multiplier belongs to this model's input price, so 150,000 input tokens come to an estimated $0.60 on `claude-opus-5-6`.

```typescript
const countResponse = await client.messages.countTokens({
  model: "claude-opus-5-6",
  messages: messages, // conversation to be sent
  system: system, // system prompt to be sent
});
const estimatedInputCost = countResponse.input_tokens * 0.000004; // $4/1M tokens
```